**Worked example: giving two teams access to Claude Fable 5.1 in a ZDR organization**

Priya is an Owner of a Claude Console organization that uses the Claude API with zero data retention (ZDR). The organization has access to Claude Fable 5.1, a Covered Model that requires 30-day data retention, and it has no express authorization from Anthropic to use it under ZDR. Two teams want the model. The search team has a Workspace named `search`, and the support team has been working in the default Workspace.

The support team needs a different home first. Retention for the default Workspace is managed at the organization level, so the per-Workspace setting doesn't apply to it. Priya creates a new Workspace named `support`.

She then opens the **Data retention** page at platform.claude.com/settings/privacy, picks `search` from the dropdown menu at the top, selects "Standard data retention (30-day retention)", and clicks "Save." A confirmation dialog shows the terms, and retention turns on once she accepts them. Because retention is configured separately for each Workspace that will use Covered Models, she repeats the whole sequence for `support`.

To verify, she goes to the **Workspaces** page at platform.claude.com/settings/workspaces. For each of the two Workspaces she clicks the menu button on its right and selects "Data retention." Both now show **30 day retention** instead of **Zero data retention**.

The search team asks whether it should generate fresh credentials. It doesn't need to. Requests to Claude Fable 5.1 from the API keys that `search` already had now succeed, because retention is on for that Workspace and the organization already had access to the model.